**The plan says 80 cases, the runner finds 64**

A mismatch like this one must stop an eval pass on a Claude-powered app before it begins; logging a warning and continuing is the wrong response. Catching it depends on the runner reporting what it is really about to execute, namely the number of cases, the reps per case, the model and the estimated cost, so that the figures can be held against the approved plan. In the `/claude-api hillclimb` loop this comparison precedes each round's full pass and is known as printing the resolved scope.